Four old Contracts finals are spread across Elliot's desk. All four open with a long issue-spotter, but only two include a policy essay, and he cannot decide how much that essay should shape his plans.

The exam-forecast skill in Anthropic's claude-for-legal law-student plugin sorts this out in its cross-exam analysis. Stable patterns are those that appeared in most or all past exams: subject weights, question style, and professor hobby horses, meaning topics the professor keeps testing, as in "always tests third-party beneficiaries even when it's a minor topic in class". Variable patterns appeared in some exams but not all: policy essays, open-book vs. closed-book differences, and take-home vs. in-class differences. Elliot's issue-spotter would count as stable, while a policy essay appearing in 2 of 4 exams is a variable pattern.